**One of our tools returns an internal token in its result. Worry or not?** The customer holds the Enterprise Frontier Safeguards bucket and sends requests through our platform, but their traffic is tame and has never raised a Safety Case.

Remove the token. Under Enterprise Frontier Safeguards (EFS), a customer who holds the bucket and sends requests might infer text that you add to those requests, even when no Safety Case arises. That covers tool results, tool definitions, your system prompt, and any other text your platform adds, so keep secrets out of all of it. Tool results have a second exposure: if a request does lead to a Safety Case, the bucket receives a Transcript, a readable copy that shows tool calls with their results to the customer's team.